**"Add extra header"**

"Add extra header" supplies additional headers that a remote MCP (Model Context Protocol) server needs, such as a tenant ID. It is found under Other options while adding a custom connector in Claude, and you use it before clicking "Add." The option is part of the setup for individual Pro and Max plans and for owners adding a connector to a Team or Enterprise organization.